Legal plugins for Claude are practice-area plugins that a team can add, according to Anthropic's Claude for legal teams page (claude.com/solutions/legal). They combine tools, skills, and integrations to tune Claude to an industry. The areas named are contract review, NDA (non-disclosure agreement) triage, and compliance workflows, with "and more" indicating that the list is not complete. All of them can be configured to an organization's playbook and risk tolerances.